**Capping spend for a company, a group or a person**

An Owner or Primary Owner on a Claude Enterprise plan may need to cap spending at different scopes, and each scope has its own control. To cap one specific user, set an Individual limit. For a group managed with role-based access controls (RBAC), use Group controls. A cap on the whole Claude Enterprise org is the Organization limit, which needs care because hitting it removes access for every account. Together these make up the plan's three-level hierarchical spend control system, ordered Organization first, Group controls second and Individual third.